**Will my database still exist after the teardown?**

Location decides it. When you remove self-hosted Claude Managed Agents from a Kubernetes cluster, a database that sits outside the stack's two namespaces is left as it was, while one running inside them is destroyed. Session `/workspace` volumes and Secrets in those namespaces are deleted as well, since nothing in them is spared. The two namespaces to check are `cma`, used by the sandbox chart, and `cma-server`, used by the server chart.